**Q: I'm on the product side and counsel says they'll run Claude's PIA skill on our feature. Should I expect a questionnaire, and what will it ask first?**

Expect a conversation rather than a form. The pia-generation skill in Anthropic's claude-for-legal privacy-legal plugin tells Claude to get answers from the product team before writing any of the Privacy Impact Assessment (PIA), and says conversational is fine.

Its "what and why" questions ask what the feature, product or change is and what problem it solves for users. They ask which personal data it touches, down to specific fields, since "user data" is not an answer. They also ask whether any of the collection is new or all of it is data already held, and whether the processing is storage, analysis, sharing or automated decisions.